A pull request at a translation agency adds a just-released Claude model to the settings of the agent server that runs its subtitle-drafting agents. The reviewer notices that the new block says nothing about effort and asks whether leaving it out is harmless.

The omission has a consequence. The block is a model entry, which on a self-hosted Claude Managed Agents server is the way to use a model without the provider's model list, for instance when an `anthropic` or `bedrock` server can't read that list. An added model entry should set its `effort_default`. Otherwise, the model can inherit an earlier model's default effort level, so the subtitle agents could run at a default that came from a different model.

The author adds `effort_default` to the entry with the level the team intends. After the merge, the team restarts its servers, as any such settings change requires.